**Q: Funny one: I authorized my Zoom app a few times while testing, kept the first token I got, and now Zoom says it's been revoked. I didn't revoke anything! What happened?**

The repeated authorizations did it. Zoom OAuth error 4741, "The token has been revoked.", happens when you perform multiple authorizations, according to the OAuth error reference in the Zoom plugin for Claude. With multiple authorizations, the last token issued is considered valid and the previous ones are invalidated, so the first token you kept no longer works.

The fix is to make sure you are using the latest valid authorization token, meaning the most recent token from the latest authorization.